**What separate Chat and Cowork options mean**

Seeing both a **Chat** option and a **Cowork** option in Claude's message box tells a user that the account still treats chat and Claude Cowork as separate. Those two options are the sign that the unified Claude experience, where the two share a single conversation, has not yet been enabled for the account. Looking at the message box right after opening Claude is how a user finds out.